Two ways of continuing work on the Claude Messages API treat the advisor call limit differently. Resuming after `pause_turn`, or sending a last message made up solely of `tool_result` blocks, extends the same turn, so consultations the executor model already had with the advisor model are carried forward. Resuming with a resumption token under Resumable Messages, which is in beta, applies the limit request by request, and the turn may go over it. The limit is `max_uses` on the beta advisor tool definition.